**Where does `"ephemeral"` go in C#?**

*Okay, so a teammate told me that to cache our huge style-guide system prompt I need a cache marker whose type is "ephemeral". I'm using the Claude C# SDK and right now `System` is just a string. Where do I type that word?*

Nowhere, because `CacheControlEphemeral` fills in `Type = "ephemeral"` by itself. The part that has to change is the string. Move the prompt into a `TextBlockParam` inside a `List<TextBlockParam>`, and put the cache marker on that block's `CacheControl` property:

```csharp
System = new List<TextBlockParam> {
    new() {
        Text = styleGuidePrompt,
        CacheControl = new CacheControlEphemeral(),
    },
},
```

Keep the explicit `List<TextBlockParam>`, since an array literal does not convert to the type that `System` takes.